**`github_token` and `id-token: write`**

`github_token` is an optional input of the Claude Code GitHub Action, `anthropics/claude-code-action@v1`. When it is omitted, the action authenticates as the Claude GitHub app that was installed during setup. Pass a token only if you want to override that identity. For the default sign-in as the app, the workflow grants this permission:

```yaml
permissions:
  id-token: write
```